# The vocabulary of riv2025-long-horizon-coding-agent-demo

The repository anthropics/riv2025-long-horizon-coding-agent-demo contains an autonomous agent that builds full-stack applications from GitHub issues. It was made for the AWS re:Invent 2025 demo and has since been archived. Its developer onboarding guide, ONBOARDING.md, defines six terms that separate the system from its inputs and its product.

The first distinction is between what runs and what gets built. The **harness** is the codebase of the repository itself, meaning the system that runs the agent, and not the app being built. The **generated app** is the code that the agent writes. That app is Canopy, and its code lives on the Git branch `agent-runtime`.

Two terms name what the agent starts from. The **scaffold template** is the directory `frontend-scaffold-template/`, a pre-configured React+Vite project that the agent copies as a starting point. The **build plan** is the file `prompts/canopy/BUILD_PLAN.md`, the full specification that the agent reads and implements. The template provides initial project files, and the plan states what must be built.

The last two terms concern progress. **Phase completion** is how the agent is incentivized. Work is divided into phases, each with a clear deliverable that unlocks the following phase, and `prompts/system_prompt.txt` is the file to consult for them. **deploy-state** is a parameter in AWS SSM Parameter Store. The deployment of the AWS CDK infrastructure happens in CI/CD, and deploy-state is the bridge between that deployment and the agent's awareness of what is deployed.